**Q: We track Claude rate limits across several organizations and join rows on each entry's top-level `id`. Nothing matches. What should the join key be?**

Use the `id` inside the `group` object, the one with the `rlg_` prefix. In the Rate Limits API, each entry describes a rate limit group, and that group's `id` is the same in every organization and on every workspace override. It never changes, so it works for matching entries across organizations or against your own catalog.

Your join fails because the entry's own `id` differs for each organization. The `models` list is no substitute either: it changes when Anthropic moves a model between groups. Neither field is a stable key for the group.